**Q: Every Claude Code hook gets the same default time limit, doesn't it? And can I change it?**

No, the default depends on the type of hook. According to the hook-development skill in the plugin-dev plugin, command hooks, which execute bash commands, default to 60 seconds. Prompt hooks, which use LLM-driven decision making, default to 30 seconds.

You can change the limit for an individual hook by adding a `timeout` field to its definition. This command hook sets `timeout` to 10 in place of the 60-second default:

```json
{
  "type": "command",
  "command": "bash script.sh",
  "timeout": 10
}
```

Setting appropriate timeouts is one of the skill's recommended practices, and it also warns against creating long-running hooks.